**Q: Which files count for `skipDangerousModePermissionPrompt` in Claude Code? And will setting it to `false` force the bypass confirmation to come back?**

The key, which skips the confirmation dialog shown before a session enters `bypassPermissions` mode, takes effect from user settings, local settings (`.claude/settings.local.json`), managed settings, and files passed with `--settings`. Background sessions are stricter and count only user and managed settings. An untrusted repository can't skip the dialog for you.

Setting `false` doesn't force anything, because Claude Code treats it the same as unset. The dialog appears unless another of those files sets `true`, so a `false` in one file won't cancel a `true` in another. With the key unset everywhere, which is the default, you get the dialog.